A plant geneticist asks an AI how to improve an experiment and gets advice that could apply to any lab. When he explains his system in detail the answers improve, but he keeps a text file of background to paste in again each morning.

According to AI Fluency for Scientists (beta), a Claude Academy course, AIs tend to give generic answers unless they have context about your work. The part titled "Give AI the context and goals it needs" shows what an AI needs to know to be helpful, and how to make that context persist between sessions, which is the job his text file was doing. By the end of that part he will have an AI that already knows his research, his methods and his goals, plus five experiments to try with it.